Admitting all IPv4 addresses, or shutting out every system covered by the IP allowlist apart from the caller's own, is within reach of whoever holds a credential that can replace a Claude organization's list through the Admin API (beta). For a Claude Console organization, the blocked systems can include the ones sending production API traffic. A staffing change doesn't end this access in Claude Enterprise: when a key's creator moves to another role or departs, the key stays usable. The key in question is an Enterprise Admin API key scoped with `write:ip_allowlist`.